A freight company runs its shipment-tracking assistant on a cloud provider and reaches Claude through that provider's offering. A new developer, used to personal projects, opens the Claude Console to look for a credential to put in the service.

That search is aimed at the wrong place. When code calls Claude through a cloud platform, it uses that platform's credentials. The rule applies to Claude Platform on AWS, Claude Models on Google Cloud, Claude in Microsoft Foundry, and both Amazon Bedrock offerings (`bedrock-mantle` and `bedrock-runtime`).

CLI sign-in, Workload Identity Federation, App Attest and Developer API keys are the methods for accounts and organizations in the Claude Console (`platform.claude.com`). So the developer first finds out which platform the assistant uses to reach Claude. If the answer is Claude in Microsoft Foundry, for example, that platform's credentials are the ones to configure.